**Q: Checking my understanding: the well position and plate barcode get nested with the sample info, while the absorbance reading stays on the measurement?**

That matches the field classification guide in the Bio-Research plugin's instrument-data-to-allotrope skill. For Allotrope Simple Model (ASM) output, these fields must be inside `sample document` rather than flattened on the measurement: `sample identifier`, `written name`, `batch identifier`, `sample role type` (standard, blank, control, unknown), `location identifier` (a well position such as A1), `well plate identifier` (the plate barcode) and `description`. In the guide's correct example, `measurement identifier` and `absorbance` remain at the measurement level:

```json
{
  "measurement identifier": "TEST_001",
  "sample document": {
    "sample identifier": "Sample_A",
    "location identifier": "A1",
    "well plate identifier": "96WP001"
  },
  "absorbance": {"value": 0.5, "unit": "(unitless)"}
}
```